"We'll try it from the test organization and move it over later," a developer tells her team at a furniture-assembly instructions startup. She wants a dry run of connecting the company's AWS account to Anthropic.

A linked cloud account doesn't allow that dry run. Once the account is linked in Anthropic's Verification Portal, the customer can neither unlink it nor move it to another Anthropic organization. Both changes require contacting the account team or Anthropic support. Removing the verification access in AWS doesn't undo it either, because the account stays linked.

The check to make beforehand is quick. The name of the organization she is currently signed in to appears at the bottom of the portal's sidebar, and clicking that name lets her select another. She should confirm that it shows the intended organization before she clicks **Link account**.